**One admin session, line by line: what Claude Tag writes to the Activity Feed**

An administrator at a Claude Enterprise organization runs a script against the Claude Tag API, which is in beta, takes the beta header `experimental-claude-tag-2026-10-21`, and is offered to no other kind of organization. The Compliance API is on, so the Activity Feed is recording. In the event names below, "agent" stands for a Slack channel or workspace and "proxy profile" stands for a Claude Tag Bundle.

**09:00, a channel is set up.** Two events appear. `ccr_agent_created` reports the setup, and `ccr_agent_slack_binding_created` reports that the channel is tied to its Slack IDs.

**09:02, a second setup request returns a channel setup error.** The same two events appear for this channel too. The request had already set the channel up before it returned the error.

**09:05, a Bundle is attached to the first channel.** An attachment made with the API records `ccr_agent_proxy_profile_bound` and nothing else.

**09:10, a setting on the channel changes.** The feed gains `ccr_agent_updated`.

**09:15, the Bundle's plugins are edited.** This is a change to the Bundle itself, so the event is `ccr_agent_proxy_profile_updated`. Edits to its instructions or repositories use that name as well.

**09:20, the Bundle is detached.** The event is `ccr_agent_proxy_profile_unbound`.

**09:30, the second channel is removed.** The session ends with `ccr_agent_deleted`.

All of these events name the same actor, because the script made every change with the API. That actor is an `api_actor`, and it carries the `apikey_` ID of the Enterprise Admin API key that the script used.